**Q: Do gRPC and WebSockets work through the self-hosted Agent Proxy? A Google Cloud client library just stopped connecting.**

Mostly they don't. Through the self-hosted Agent Proxy (public beta), which you run between self-hosted Claude Code sessions and the services they call, WebSockets fail to every host other than the Anthropic API. gRPC clients fail too. Some Google Cloud client libraries are gRPC clients, which may explain your error, and Claude Code's `grpc` telemetry export is affected in the same way. Where a library offers a REST transport, switch to it. For Claude Code telemetry, set `OTEL_EXPORTER_OTLP_PROTOCOL` to `http/protobuf`, point `OTEL_EXPORTER_OTLP_ENDPOINT` at your collector's HTTP endpoint, and allow `POST` to the collector's host and port in a Claude Tag bundle that applies to the sessions.